**What's in the event Claude Desktop sends when an SSH host's sandbox check fails?**

With `otlpEndpoint` set, the collector gets `desktop_ssh_sandbox_check_failed`. Its `reason` is `cannot_start`, `unsupported`, `overridden`, or `unknown`, and `backend_kind` is `ssh`. The `sandbox_on` attribute has three states: `false` when Claude Code reports that no sandbox is running, `true` when it reports a sandbox that Claude Desktop can't match to your policy, and absent when Claude Code doesn't say. Two situations send nothing: a start refused under `sshHostSandboxUnavailable` set to `refuse`, and a sandbox that passes the check but fails later. A missing event is therefore no proof that the sandbox runs.